Review criteria, in a Claude Tag document review, are the standard that Claude checks each document against. They can be whatever your team already uses. A checklist works, as does a policy document or a filing list (a list of filings to check). Claude reads the criteria from the tool connected to the Slack channel, the same place it reads the documents, so your `@Claude` message only has to name which criteria apply.